The `reqwest` feature of the `anthropic` crate, Anthropic's public beta Rust SDK for the Claude API, provides the default HTTP client without TLS. Each TLS feature (`rustls`, `rustls-no-provider`, `native-tls`) enables it. When `reqwest` is off, you provide your own HTTP client through the `transport` module. The similarly named `reqwest-0_13` is a separate feature: it allows configuring the default client with reqwest 0.13's own types, or passing in your own `reqwest::Client`.

```sh
cargo add anthropic --features reqwest-0_13
```